When a marketplace entry declares skills directly, using `"strict": false` and a `skills` array, Claude Code gives each of those skills a name made of two parts. The plugin's name comes first, then a colon, then the name of the skill. The README of anthropics/claude-plugins-official writes this naming pattern for skill-bundle plugins as `<plugin-name>:<skill-name>`.